**Q: We've got piles of production transcripts. Can I paste them straight in as test tasks for the single-agent-loop-kit?**

Not as they are. The Baseline step of Anthropic's kit does say that real transcripts are the best source of eval tasks, and that recorded production events that can be replayed are the best source of realistic state. Each real request, however, has to be rewritten onto the test accounts and records before it becomes a task. Real names, order numbers and addresses do not go into task files or traces. There is a practical reason as well: those real records would not exist in a sandbox anyway.